The producer of one show at a podcast network wants only that show's Claude costs. Projects there carry a label with the key `show`, and this one has the value `nightshift`.

A project tag filter in the Usage and Cost Analytics API (beta, header `analytics-usage-cost-2026-08-24`) returns only usage with that value:

```text
tags[claude_project][show][]=nightshift
```

This filter has a side effect. Its key and value are part of the URL, so both can appear in request logs. To keep a value out of the URL and the logs, the developer groups by the tag and reads only the rows for `nightshift`:

```text
group_by[]=tags.claude_project[show]
```

Two conditions come with that alternative. The request must stay within the grouping limits, such as a longest range of 31 days, and the key `show` still appears in the URL.